An Owner at a publishing house wants to adjust Claude for the editorial Slack channel alone and worries that any change will hit the whole company. In Claude Tag, the product that runs Claude in Slack, most admin settings apply per scope. A scope is a channel, a workspace, or the whole organization, so a change can be aimed as narrowly as a single channel.

She opens `claude.ai/admin-settings/claude-tag`, goes to the **Channels** tab under **Claude's access**, and picks the editorial channel, since each scope has its own page there. Picking the workspace's page instead would aim the change at that broader level. "Most" matters here: some settings, such as those on the **Personal connectors** tab, apply to the whole organization. Most controls need the Owner role or, on the Enterprise plan, the **Claude Tag Admin** permission.